To carry a working folder from one step to the next, the author of a font-packaging assistant saves the path in a variable and prepends `cd` to each command Claude requests, launching a fresh shell every time.

The workaround disappears once the application hosts the Claude API's bash tool (`bash_20250124`) as intended, with a single long-lived bash process that runs every command. Anthropic's Python example wraps such a process in a `BashSession` class, whose `execute_command` method writes a command to the shell and returns its output:

```python
bash_session = BashSession()
print(bash_session.execute_command("cd /tmp && pwd"))
print(bash_session.execute_command("pwd"))  # still /tmp
```

The working directory, environment variables and created files all remain for the next command. That persistence lets Claude chain calls through a multistep task: `pip install requests`, then writing `fetch_joke.py`, then `python fetch_joke.py`. The API itself is stateless, so keeping the process alive is up to the application.